`connector-output/connection-plan.html` is the file where the Claude for Manufacturing `custom-connector` skill saves its connection plan. It is a single internal file, saved over the one from the last run. For each system it holds the tier decision record, listing every rung of the access ladder with the call that checked it, or "not checked" and why. It also records what was ruled out, the sources and the proposed field mapping. Claude is told to name the path in its reply. With no way to write a file, it prints the plan in the reply below the comparison.